**I've seen two Amazon Bedrock identifiers for Claude Mythos 5.1, one starting with `global.` and one without. Is one of them a typo?**

Both are valid, and each belongs to a different Bedrock platform listing:

| Platform | Model ID |
| :-- | :-- |
| Amazon Bedrock | `anthropic.claude-mythos-5-1` |
| Amazon Bedrock (bedrock-runtime) | `global.anthropic.claude-mythos-5-1` |

Pick the row that matches your integration. If you go through bedrock-runtime, the ID begins with `global.anthropic.`, and on Amazon Bedrock otherwise it begins with `anthropic.`. Neither matches the bare `claude-mythos-5-1` used on the Claude API, Microsoft Foundry and Google Cloud. Claude Mythos 5.1 is limited to organizations verified through Anthropic's verification programs.